To configure Inference hooks, a Claude Enterprise organization works through five tasks. It allows the feature for the organization, sets up and tests its AI security server (the HTTPS service that returns allow or deny verdicts), chooses what to check, chooses how failures are handled, and enforces verdicts. The work requires the `organization:manage` permission in claude.ai, which only the Owner and Primary owner roles hold.